Claude Tag, which lets people in Slack bring Claude into a conversation by mentioning @Claude, gained support for Slack group DMs according to an entry in Anthropic's Claude changelog dated October 2, 2026. A group DM is a direct message conversation among several people. With this change, a few people can share a task with Claude inside such a conversation, and none of them has to create a channel first.